**Q: Claude Code's Windows install script failed, and the underlying error isn't about a locked file or TLS. What's left to try?**

That depends on which headline message you got. If it was `Failed to get latest version`, test your network connectivity to `downloads.claude.ai`, resolve whatever the check turns up, and then repeat the install. If it was `Failed to get manifest` or `Failed to download binary`, there's nothing to fix up front, so just run the install command a second time. The specific error sits after the first colon of the message in PowerShell, or in the `curl` line above the message in CMD. Should that same specific error return, report the problem.